Several attachments in one request for quote do not make several inquiries in the claude-for-manufacturing plugin. They stay together as a single inquiry, with each part given its own row. Because one part may be due on a different date from another, delivery is recorded row by row in `required_delivery`, and a repeat part can carry its estimated annual usage in the optional `eau` field. These rows are the line items of the plugin's intake form.